**Keeping a tool's schema and my Rust type in sync**

*Every time I rename a field, I forget to update the JSON that describes the tool to Claude. Any fix in the Anthropic Rust SDK?*

Stop maintaining the JSON. The `schemars` crate derives the schema from the Rust type and its doc comments, so there's a single definition. Build the tool with `Tool::for_type`, then attach it with `add_tool()`:

```rust
// cargo add anthropic schemars serde --features anthropic/schemars,serde/derive
#[derive(serde::Deserialize, schemars::JsonSchema)]
struct GetWeather {
    /// The city to look up
    city: String,
}

let tool = Tool::for_type::<GetWeather>("get_weather").description("Get the weather in a city");
let params = MessageCreateParams::builder()
    .model(Model::ClaudeOpus5_6)
    .max_tokens(1024)
    .add_tool(tool)
    .messages([MessageParam::user("What's the weather in Lisbon?")])
    .build();
```

The tool's name and description are still strings that you supply. This SDK is in beta.